**`--aws-sigv4` for Bedrock Stream Events**

`--aws-sigv4` is the curl option that signs a request with AWS Signature Version 4 (SigV4). Anthropic's sample call to Stream Events, the beta endpoint that streams a Claude Managed Agents session's events on Amazon Bedrock, authenticates this way. The option's argument has four colon-separated parts: `aws`, `amz`, the AWS region, and the service name `bedrock`.

```bash
--aws-sigv4 "aws:amz:$AWS_REGION:bedrock"
```

The `$AWS_REGION` variable in this argument is the same one that appears in the hostname, `bedrock.$AWS_REGION.amazonaws.com`.